An engineering manager, Ingrid, reads an escalated complaint that mentions her team's tracker and chat channel. She assumes that a ticket was filed and a message was posted, yet both places are empty.

The message came from `forward_bugs_to_engineering`, an example TypeScript action (a one-click chat operation) in the Actions Specification (v2) of the email-agent demo in `anthropics/claude-agent-sdk-demos`. Its handler composes an email containing the priority, the affected feature, reproducibility, the reporter (`email.from_address`), the report date (`email.received_at`), the AI analysis, and the full original subject and body. The last line reads:

```text
Please investigate and update the ticket in Linear. Tag in #eng-bugs when you have an update.
```

That line is only text addressed to the engineers. The handler makes no call to Linear or Slack; it just inserts the `#eng-bugs` string into the body. Ingrid's team has to update the ticket and post in the channel themselves.